Web search, code execution and web fetch are the main server tools on Claude Platform. A server tool is one that the developer declares in the `tools` array and Anthropic runs on its infrastructure. Web search searches the internet and returns results with citations. Code execution writes and runs Python in a sandbox. Web fetch retrieves the full content from URLs. In all three cases the result comes back inside the same response, with no agent loop in the developer's code.